# Troubleshooting: Claude API subagents all read a shared document uncached

**Symptom.** An orchestrator (the main agent) on the Claude Messages API fans work out to several subagents that begin with the same long document. Prompt caching should let them reuse that prefix, but every one of them processes it uncached.

**Background.** A subagent here is an ordinary request with its own `messages` array and a brief system prompt. Python code often launches a batch with `ThreadPoolExecutor` and `pool.map`, then joins the answers into a single user turn for the orchestrator to decide from.

**Cause.** A cache entry becomes available only after the first response begins. Requests started together all arrive before that point, so none finds an entry to read.

**Fixes.** Either one works:

1. Pre-warm the shared context, so that the cache entry exists before the batch goes out.
2. Stagger the launch. Send one subagent alone, wait until its reply starts streaming, and then send the rest.

**Check whether the context needs sharing at all.** A subagent should get only what its subtask requires. In the Claude Cookbook's latency demo (November 2026), the Opus 5.5 orchestrator held the underwriting manual, while the subagents received just the claim record and one question each, because their job was fact lookup.

**Check the subagent model.** That demo chose Haiku 5.5 for its speed, which suits simple lookups such as whether a police report was filed. A subtask that takes more judgment may need a larger model. A latency gain in the same direction is still expected in that case, since part of it comes from running the pieces in parallel and waiting only for the slowest.